**We're staying on AWS. For an image-heavy Claude workload, does it matter whether we choose Bedrock or Claude Platform on AWS?**

It matters for how you deliver the images. Amazon Bedrock and Amazon Bedrock (bedrock-runtime) both accept only base64 image sources, and on the Messages API both limit each image to 5 MB, base64-encoded, with a lower total request size. Every picture has to be encoded and embedded in the request.

Claude Platform on AWS has no base64-only restriction. Its vision availability matches the Claude API's, covering the Messages API and Claude Managed Agents. Model coverage won't decide it for you, since all three AWS offerings support image input on all Claude models. If your design references hosted images by URL, Claude Platform on AWS is the one that fits.